**Q: Which of the "deferred" tools in the Claude add-ins for Office ever show the user an approval prompt?**

Three of the six can. In Claude for M365 (Excel, PowerPoint, Word, Outlook), the OpenTelemetry attribute `tool.accept_decision` has the value `deferred` for tools that the add-in doesn't hold for approval before they start.

- `execute_office_js`, which runs a script Claude wrote, asks only if the script reaches a step that needs approval, such as a document change in "Ask before edits" mode or a mailbox search the user hasn't yet allowed. It can finish with no approval card.
- `set_appointment_recurrence` and `update_writing_style` ask before they write.
- `store_blob`, `present_draft_email` and `present_draft_event` never ask.

Custom collectors that receive these spans are available to Claude Enterprise organizations and to direct-provider deployments (Amazon Bedrock, Google Cloud Vertex AI, Microsoft Foundry, or an LLM gateway).